`Response` and `File` objects can go straight into `client.files.upload()` in the Anthropic TypeScript SDK, with no wrapper. The `Response` must come from the built-in `fetch`, and the `File` is an instance of the web `File` API. In both cases the content type sent to the Claude API is the one that the object already carries.

```typescript
await client.files.upload({
  file: await fetch("https://somesite/file")
});

await client.files.upload({
  file: new File(["my bytes"], "file.txt", { type: "text/plain" })
});
```